**Q: What goes into "Company 101" in the initiating-coverage skill? I keep seeing the name and don't know which visuals it means.**

Company 101 is one of the report sections that Task 4 (Chart Generation) uses to group its required charts. Task 4 belongs to the initiating-coverage skill in the equity-research plugin of Anthropic's anthropics/financial-services repository. The section has seven charts:

- chart_05: Company Overview/Timeline
- chart_06: Key Milestones Timeline
- chart_07: Organizational Structure
- chart_08: Product Portfolio Overview
- chart_09: Customer Segmentation
- chart_15: Market Size Evolution (TAM)
- chart_16: Competitive Positioning Matrix

The numbers are not consecutive, since the list jumps from chart_09 to chart_15. All seven draw on the company research document produced in Task 1.